Ten recent launch reviews written by product counsel, rather than ten product requirements documents (PRDs), are what Anthropic's product-legal plugin wants to read during setup. There are two ways to supply them. With a connected tracker (Jira, Linear or Asana), Claude is instructed to search for tickets carrying legal review comments or a "legal review" status and retrieve the last 10-15. Without one, the user names a folder or a few documents. These are the seed documents of Part 4 of `cold-start-interview` in the claude-for-legal repository.